An escape-room booking platform has its agent server running, and the developer is now looking for the tool that sets up an environment and issues its key. She has an Arm-based Linux box and an older Intel Mac on her desk.

In self-hosted Claude Managed Agents, where you run the service yourself, this is the job of the admin CLI, `cma-server-admin`. It creates environments and their environment keys. An environment key is the credential held by workers that poll the server, and it authenticates one environment's work queue and that environment's sessions. The admin CLI itself authenticates to your server with the server API key.

Platform support decides which machine she uses. `cma-server-admin` runs on Linux, both x86-64 and Arm, and on macOS on Apple silicon. The Arm Linux box qualifies. The Intel Mac is not among the listed platforms.